Fast mode, available for Claude Fable 5.2 (`claude-fable-5-2`), has three defining points. Its benefit is faster output from the model. Its scope is requests made through the Messages API. Its cost is premium pricing. The model's base prices are $8 per million input tokens and $40 per million output tokens, and fast mode is charged at a premium. A dedicated Fast mode page in the Claude Platform documentation covers the feature.